Priya works on two repositories at once and keeps a terminal open for each, both running Claude Code on her laptop. She wrote a small mod, which is a Claude Code plugin whose code can draw interface such as a pane, and it remembers a running tally between restarts. One morning the tally in her second terminal starts at a number she only ever reached in the first.

Nothing is broken. Local Claude Code sessions on one machine that run the same mod share a single `$.store`, the place where a mod saves values that outlast a session. Whatever one session saves with `$.store.set`, another can read with `$.store.get`, and it can also overwrite that value. Priya should design her saved values as data that several sessions may touch. This sharing applies to local sessions; an Anthropic-hosted cloud environment keeps `$.store` on that session's VM instead.